Microsoft Graph Explorer and the Purview compliance portal are two places to find Microsoft Purview sensitivity label GUIDs when an admin can't run PowerShell. In the portal, the GUID is visible in the URL when a label is opened for editing. In Graph Explorer, the request is:

```
GET /security/informationProtection/sensitivityLabels
```

The GUIDs are what label-based `access_policies` statements for the Claude for Office add-in match on.